**Q: I'm writing a typed model for the response of the Claude API's Get IP Allowlist endpoint. What are the top-level fields?**

`GET /v1/organizations/ip_allowlist` (beta, header `anthropic-beta: admin-ip-allowlist-2026-10-22`) returns a `BetaIPAllowlist` object with four fields. `type` is `"ip_allowlist"`. `enforcement` is an object that says whether the list is enforced. `ip_ranges` is an array of strings with the allowed ranges. `ip_ranges_version` is an opaque string that versions those ranges. A 200 response looks like this:

```json
{
  "enforcement": {
    "admin_access": {
      "type": "any_address"
    },
    "type": "enabled"
  },
  "ip_ranges": [
    "192.0.2.0/24",
    "2001:db8::/48"
  ],
  "ip_ranges_version": "308c1d686d21b8f5ba8ad995ce27a5c68ffb2278b0979e6446406b4fdb02a5ae",
  "type": "ip_allowlist"
}
```

Model `enforcement` as a union, since its enabled and disabled variants have different shapes.